**Q: Headline for an earnings update: is "Nike Quarterly Update" fine?**

No. The best-practices guide in the earnings-analysis skill of Anthropic's earnings-reviewer plugin (GitHub repository anthropics/financial-services) lists that exact headline as a bad example because it is too generic and has no takeaway. It also rejects "Company Reports Earnings" (states the obvious, no analysis) and "Q3 Results Analysis" (no company name, no view). A good headline names the company and quarter, states the key takeaway or driver, and gives the view, such as the rating action or the price target (PT). One of the guide's illustrative good headlines is "Apple Q1 FY24: Services Beat, iPhone Miss - Mixed Quarter, Lowering PT to $185".